Team and Enterprise plans had their own rules in Anthropic's August 25, 2026 announcement about Claude's memory. Admins controlled the availability of memory for their organization, and memory was off for individual users until they turned it on. A later update altered the default, but only for members of most organizations created on or after October 31, 2026 (Pacific Time); organizations created earlier were unaffected.